**Briefing: the Box and Anthropic webinar on enterprise AI agents**

Anthropic and Box jointly presented a webinar called "AI agents in the Enterprise: Leadership lessons and demos from Box and Anthropic." The session was framed as a technical deep dive into AI agents, and it is available on demand on claude.com. Three speakers were featured: Michael Gerstenhaber, listed as Head of Product Management at Anthropic; Barry Zhang, listed as Member of Technical Staff at Anthropic; and Ben Kus, listed as CTO at Box.

The format had two halves that ran together. Practical lessons for leaders dealt with how to build and scale sophisticated AI agents, and hands-on demos accompanied them.

Among the live demonstrations, one was promoted as an "exclusive first look" at Claude Code. Anthropic described Claude Code as its first agent product, and the product was in research preview when the webinar took place. That status describes Claude Code at the time of the session.

The model named for the event was Sonnet 3.7, whose latest innovations were shown in action. Box's own plans were also on the agenda: the session covered how the company was reimagining its roadmap so that it focused on enterprise AI agents.